The Claude Duet waitlist is on the product page at claude.com/product/claude-duet. To join it:

1. Select "Join the waitlist."
2. Enter your name and email address. If you already use Claude, give the address on your Claude account.
3. Choose your Claude plan and your phone type, iPhone or Android.
4. Select "Submit."

People are added gradually, and an email arrives when it is your turn. Claude Duet is a research preview for Pro, Max, and Ultra plans in the US, India, Indonesia, Brazil, and Japan.